**Can I send only the tool output as my follow-up request, or does Claude need the earlier messages as well?**

Include the earlier messages. A Messages API request that hands back a first tool result carries three: the user's question, Claude's response with its `tool_use` block, and a user message with the `tool_result`. The `tool_use_id` must be the same ID as the `tool_use` block's `id`. In Python:

```python
tool_use_id = "toolu_01D7FLrfh4GYq7yT1ULFeyMV"

messages = [
    {"role": "user", "content": "Will product MUG-7 sell out before a reorder lands?"},
    {"role": "assistant", "content": [
        {"type": "tool_use", "id": tool_use_id, "name": "get_record", "input": {"id": "MUG-7"}}
    ]},
    {"role": "user", "content": [
        {"type": "tool_result", "tool_use_id": tool_use_id,
         "content": "stock: 140, sales by week: 20, 35, 61, suppliers: SUP-2, SUP-5"}
    ]},
]
```

Any thinking blocks from Claude's response stay in the assistant message. With interleaved thinking (reasoning between tool calls), Claude Opus 5.6 can then begin by thinking about the result.